`handoff_request` is what the Valuation Reviewer managed-agent template in Anthropic's anthropics/financial-services repository uses to pass work to GL Reconciler. To feed flagged portfolio companies (portcos) into GL Reconciler, the agent emits a `handoff_request` for `gl-reconciler`. The repository's `scripts/orchestrate.py` then routes that request.